After drafting a round of questions with Claude, a pub quiz host wants to see every web lookup made along the way. The Mac app's developer considered asking Claude to recite its searches, but the record already exists.

Claude for Foundation Models, the beta Swift package connecting Claude to Apple's Foundation Models framework on the OS 27 betas, reports each server tool call (web search, web fetch or code execution, run on Anthropic's infrastructure) as a `ClaudeServerToolActivity`. The property `session.transcript.claudeServerToolActivities` lists them for the entire conversation.

```swift
for activity in session.transcript.claudeServerToolActivities {
  if case .webSearch(let search) = activity.content {
    print(search.query)
  }
}
```

An activity's `content` describes the call. For a web search, matched as `.webSearch(let search)`, that includes the `query` and, once they arrive, the search results.